A streamed Claude response can change models after a refusal while the stream stays open, with the new model's events added to it. Python code loops over `stream.text_stream` as usual, then calls `stream.get_final_message()` and reads `.model` to learn who answered. Client-side fallback, the beta SDK middleware, provides this, though it leaves some refusals in a stream unretried. Below, `state` tracks the model that took over the conversation.

```python
from anthropic import Anthropic, BetaFallbackState, BetaRefusalFallbackMiddleware

client = Anthropic(
    middleware=[BetaRefusalFallbackMiddleware([{"model": "claude-opus-4-8"}])],
)
state = BetaFallbackState()

with (
    state,
    client.beta.messages.stream(
        model="claude-opus-5-5",
        max_tokens=1024,
        messages=[{"role": "user", "content": "How do I prevent buffer overflows in C?"}],
    ) as stream,
):
    for text in stream.text_stream:
        print(text, end="", flush=True)
    print("\nServed by", stream.get_final_message().model)
```